**From included usage to usage credits on paid Claude plans**

A Claude Pro, Max, or Ultra subscription includes a set amount of usage. Most paid plans have a session limit that resets every five hours and a weekly limit. Verified Ultra accounts have no five-hour limit, and Max and Ultra add a separate weekly limit for Fable. Usage credits extend work past these limits: the subscriber enables them in Settings > Usage and buys a balance, and requests beyond the included usage are billed at standard API rates.

The handover comes with a warning. As a subscriber approaches the session limit or either kind of weekly limit, Claude displays a notification saying so. That message does not always update the instant billing changes, and a person who sees it lingering may conclude that access has ended. It hasn't, under two conditions: usage credits are enabled, and funds are available. When both hold, the next request is processed on credits, and the notification then reads "Now using credits." That wording confirms the account has moved to pay-as-you-go pricing.

Because the switch depends on available funds, the age of a balance matters. As a general rule, usage credits bought on or after December 7, 2026 expire 12 months after the purchase date, and unused credits are removed from the balance when they expire. Credits bought earlier than December 7, 2026 carry no expiration, and certain jurisdictions have different dates. A subscriber whose only credits have expired would have no funds to draw on at the limit, unless auto-reload, which is available only on the web, has bought more.